**The Zoom Video SDK token contract: inputs and outputs**

The partner-built Zoom plugin for Claude, published in Anthropic's knowledge-work-plugins GitHub repository, includes a video-sdk skill. One of that skill's reference files is the Video SDK Token Contract Test Spec. Its purpose is to define a single backend token contract and a single validation sequence for four kinds of Zoom Video SDK client: Android, iOS, macOS and Unity. A token contract is the agreed set of fields that a client sends to the backend when it asks for a token and the fields that come back.

Four inputs are defined, and two of them are mandatory. Every request carries `sessionName`, the session or topic identifier used for the join, and `userName`, the display name shown in the session. The other two may be left out. `roleType` shapes the role or permissions in the token's claims, which are the statements encoded inside the token. `expirationSeconds` overrides the token's TTL (time to live, meaning how long it stays valid), and the override applies only within the policy window.

The output has no optional fields. All three of the following are required:

| Field | Meaning |
| --- | --- |
| `token` | A short-lived Video SDK JWT (JSON Web Token) |
| `expiresAt` | An absolute expiration timestamp |
| `sessionName` | The join session identifier, echoed back |

Only `sessionName` appears on both sides of the contract, as a required input and as a required output. Expiry also shows up twice under different names: a client may send a TTL through `expirationSeconds`, while the backend always reports expiry as an absolute timestamp in `expiresAt`.